**I've got a grid problem with one blocked cell in each row and column, and the diagonal leaves me nothing but slivers. How should I actually arrange the blocked cells?**

Try the recipe from the "spread vs cluster" pattern in the math-olympiad skill, found in the GitHub repository anthropics/claude-plugins-official. For one-per-row/one-per-column problems it suggests three steps. First, partition into √n groups. Second, assign each group to a residue class mod √n, that is, to one of the possible remainders on division by √n. Third, place the elements in reverse order within each group. The effect, according to the skill, is that any contiguous block of √n rows or columns has its forbidden positions spread across all residue classes. The skill offers this as something to try.